**Q: My results with AI at work are hit and miss. What should I learn so they come out right more often?**

Claude Academy's AI fluency framework, from the tutorial "Building AI-fluent organizations," calls what you're describing task success: how often a task comes out right. It names three things that raise a person's task success as they learn them. These are managing context, using skills for repeatable tasks, and automating the right things. More generally, success rises as people use more tools and strategies. Treat those three as practices that help and not as a complete syllabus, because the framework has no fixed list of skills. Its fixed goal is that the task succeeds.